`ListAccountUsage` and `ListAccountCost` are the IAM actions for the Usage and Cost Analytics API on Claude Platform on AWS. `ListAccountUsage` authorizes `GET /v1/organizations/analytics/usage`, and `ListAccountCost` authorizes `GET /v1/organizations/analytics/cost`. Each action maps to its own route within the `aws-external-anthropic` namespace. CloudTrail records calls to either route with the Data event type.